Organization rows on the Readiness page of the Claude for Government tenant admin portal can be expanded. Expanding one loads that organization's full checklist inline, with the same steps as the organization Readiness page. Any button clicked inside the expanded checklist acts on the organization in that row, not on the organization currently being viewed in the organization admin portal.